# Decision guide: can an Owner restore this Claude Code feature under the HIPAA configuration?

When a developer reports a missing Claude Code feature in an organization with the HIPAA configuration, sort the report into one of three groups. "The HIPAA configuration" means either the unified one (a Claude Enterprise organization setting) or the earlier one for local sessions. Cloud sessions and Remote Control aren't available under the earlier one.

**An Owner has a setting for it**

- `--cloud`, `/teleport`, and Remote Control are refused while cloud sessions and Remote Control are off. An Owner can turn them on once the unified HIPAA configuration is applied. The toggles are at **Organization settings > Claude Code**, and Remote Control needs cloud sessions on.
- A cloud session can't be shared. Under the unified configuration, sharing is off until an Owner turns on **Share cloud sessions** at **Organization settings > Data and privacy**. Turning on cloud sessions alone doesn't enable it.

**No setting turns it on**

Under the unified configuration, `/big-bets`, Code Review, ultrareview, and self-hosted environments stay unavailable even after an Owner turns cloud sessions on.

**It is off as part of the configuration**

- The WebFetch tool is off in the terminal, although web search still works there. Moving to a cloud session doesn't bring it back, because WebFetch is off in cloud sessions too.
- `/feedback` and `/bug` are unavailable because feedback submission is off.
- Claude can't publish an artifact because artifact publishing is off.

For anything not listed here, the support article *Unified Claude Coverage for HIPAA customers* covers the unified configuration. For the earlier one, the HIPAA feature availability table lists Claude Code and Cowork features, including those an Owner can turn back on.